**Q: I'm building a gateway that approves MCP servers based on which tools they offer. Can I make that decision from the Server Card, before connecting?**

You can't, and that is intentional. MCP Server Cards are static documents describing a remote Model Context Protocol server, and they exclude definitions of primitives: tools, resources and prompts. SEP-2127 (created 2026-01-21) treats this exclusion as a safety property, because it keeps clients from trusting a static manifest for access-control or safety decisions.

The primitives a server exposes can vary by authenticated user, session, configuration, feature flags and deployment state, which a static document can't reliably represent. Primitives are always validated at runtime, so your gateway needs a live connection and the standard list operations: `tools/list`, `resources/list` and `prompts/list`.